An in-house lawyer hears from a friend that a contract review tool asked which matter the work belonged to, yet she has never seen such a question. The difference lies in a setting used by the dpa-review skill of the privacy-legal plugin (anthropics/claude-for-legal). The skill checks `## Matter workspaces` in the practice-level CLAUDE.md. When `Enabled` is `✗`, the default for in-house users, it uses practice-level context and the matter machinery stays invisible. When workspaces are enabled and no matter is active, Claude asks: "Which matter is this for?" and prompts the user either to say `practice-level` or to run:

```
/privacy-legal:matter-workspace switch <slug>
```

Her setup has the default, so the Data Processing Agreement review proceeds without the question.